**A Claude Science plugin updated, and now one lookup fails in the cloud but works on our cluster. Why the difference?**

The update may have added a new site. In that case the plugin updates, but the new site waits until it's allowed, and anything that uses it may not work until then.

That wait covers code running in the cloud. Code on a server, lab machine, or cluster that you connect to Claude may reach the new site before anyone allows it, for example over SSH or with the sandbox off. Cloud code has an exception too: it may reach the site early if your network settings already name it.